A call to the Security posture endpoint of the Compliance API, `GET /v1/compliance/organizations/{organization_id}/security_posture`, evaluates an organization's security controls and returns the outcome without keeping it. No result is stored by the call, and no Security posture attestation (the record shown in a control's `attestation` field) is ended by it. The call is not entirely free of side effects, though: a request that passes the key, scope, and version checks without a query parameter, using a parent organization key or a single-organization key on Claude Enterprise, records one `compliance_api_accessed` activity.